**Q: My check for plugins flagged with `credential-exposure` quietly stopped firing after an Anthropic Python SDK upgrade. No exception, nothing. Why?**

The string changed. In version 2.21.0 of the Anthropic Python SDK (2026-12-14), the plugin field `content_scan.reason` became an enum, and its values changed from kebab-case (hyphens) to snake_case (underscores). `credential-exposure` became `credential_exposure`. Code that compares the old strings stops matching and raises no error, which is why the failure was silent.

```python
# Old comparison: no longer matches
content_scan.reason == "credential-exposure"

# New value
content_scan.reason == "credential_exposure"
```

Search your code for every hyphenated `content_scan.reason` value, since the casing change applied to the field's values as a whole.